**Q: What are my options when a Claude model returns answers that aren't in the document I gave it?**

An answer the document doesn't back up is an unsupported answer, also called a hallucination. Claude Academy's Introduction to Evals course lists five standard ways to make these rarer:

1. Let the model say "I don't know."
2. Have it quote the supporting sentence before answering.
3. Have it cite back to the document after answering.
4. Add a verification pass, a second request that checks the first answer.
5. Restrict outside knowledge, so it answers from the document alone.

The first three are the basic steps for reducing hallucinations. You can pick a subset: the course's August 2026 demo used only the first two to fix unsupported answers from Claude Haiku 4.5.